**First time with Terraform, sorry if this is basic. Once my customer has run the S3 setup for EFS, how do they find the role ARNs and tell which version of the file they used?**

Both are Terraform outputs. The Amazon S3 Terraform setup file for a customer-held bucket with Enterprise Frontier Safeguards (EFS) on Claude Platform defines eleven:

- `BucketName`: the bucket.
- `BucketRegion`: the region of the bucket and key.
- `KeyArn`: the KMS key that encrypts the bucket.
- Seven role ARNs: `IngestRoleArn`, `ReadRoleArn`, `MaintenanceRoleArn`, `MediaErasureRoleArn`, `VerifyRoleArn`, `TranscriptsRoleArn` and `ReviewRoleArn`.
- `TemplateVersion`: the version of the file.

`TemplateVersion` answers the version question, and each role has its own ARN output. The published copy is for review only, so your customer should run only the file from the **Connect storage** dialog box.